**Error: `budget.max_list_cost must be greater than the session's consumed list cost`**

This 400 error from Claude Managed Agents (beta) rejects a session update whose new cap does not exceed what the session has already consumed at public list rates. The comparison is strict, so a `max_list_cost` equal to the consumed list cost fails just as a smaller one does. The current cap plays no part in the test. A new value may be above or below it, provided that it is greater than the consumed amount.